**Authenticating a call to Zoom's REST API**

Every request to the Zoom REST API must present an access token, with no exception given in the API Architecture guide of the partner-built Zoom plugin (anthropics/knowledge-work-plugins). The token travels in an HTTP header, where `{access_token}` is replaced by the actual token value:

```
Authorization: Bearer {access_token}
```

This arrangement is a Bearer token sent in the Authorization header.